**Two workloads: a long research agent and a quick one-shot helper. Same advisor config for both?**

Give them different `caching` settings. In the advisor tool (beta, Messages API), this field caches the advisor model's own transcript across calls within one conversation. For the research agent, use this Python definition:

```python
tools = [
    {
        "type": "advisor_20260301",
        "name": "advisor",
        "model": "claude-opus-5-6",
        "caching": {"type": "ephemeral", "ttl": "5m"},
    }
]
```

Leave the field off for the helper. With two or fewer advisor calls in a conversation, the cache write costs more than the reads save. Break-even comes at roughly three calls, and the gain grows from there. Whichever you choose, keep it fixed for the whole conversation, since toggling causes cache misses.